**I'm drawing an architecture diagram for Claude Managed Agents with self-hosted sandboxes. Where does memory store data physically live, on my side or Anthropic's?**

On both sides, for different spans of time. Anthropic hosts the memory stores and their version history, even though you run the sandboxes (self-hosting is a beta feature). When a session attaches a store, your worker places a working copy under `/mnt/memory/` in your sandbox, holds it while serving the session, and syncs changes back. A store attached with `read_only` access gets no uploads.

Once the worker finishes with the session, it deletes the copy. Add one failure path to your diagram: a worker that exits without running its teardown leaves the copy in place, and removing such leftovers is your job.